There is no orchestration code to write for a Claude Managed Agents multiagent session (beta), so the developer guides the team in plain language. The coordinator, the agent that delegates, should be told which work goes to which agent, how many subagents may run together, which responsibilities it retains (design decisions and the final summary, say), and which jobs are too minor to pass along. These instructions go in the coordinator's `system` prompt.